**Q: "gh couldn't say where the pull request's head and base stand". Meaning?**

Claude Code refused one of Claude's pushes during a watch, which is the follow-up work on a pull request that `/ship` or `/steward` runs from your session. To see the error that the GitHub CLI (`gh`) itself reports, run this in your shell:

```shell
gh pr view
```

On Claude Code versions before v2.1.331, one possible cause is a GitHub CLI older than 2.63. Check which version you have:

```shell
gh --version
```

If it is older than 2.63, update it. Then type `/steward` at the Claude Code prompt to start the watch again.